**Q: I've been writing software for a long time and the move to AI tools has me a bit lost. What did Spotify's Niklas Gustavsson suggest for people like me?**

He offered three suggestions when Boris Cherny, the creator of Claude Code, asked for advice for experienced engineers in Spotify's Office Hours interview. The first was to "focus on the types of problems that you're able to solve." The second and third came together: "give it a shot and find a way that you can use those tools in the way that you like."

Gustavsson, Spotify's Chief Architect and VP of Engineering, answered from his own experience and was careful about generalizing. He said twice that the outcome varies: the transition is always going to be personal, and it will look different for different people.